The only lawyer at a small software company is handed a long list of packages and needs to know what to do about each one, since the license names alone do not settle that.

The `oss-review` skill in Anthropic's `ip-legal` plugin (repository anthropics/claude-for-legal) is built to end in recommendations. It classifies dependencies by license family and maps the obligations to the deployment model, which is the way the software reaches its users. It also flags packages whose license is unknown and non-OSI packages posing as open source. Its recommended actions come from a set of five: comply, replace, remove, seek legal review, or seek commercial license. They are delivered in a memo that a lawyer, or an engineer with attorney access, can act on. The memo is a first-pass classification, and the lawyer decides what to do.